# Worked example: a Go command that asks Claude for project names

A developer wants name ideas for a new log viewer and decides to get them from the Claude API with the Anthropic Go SDK. Three commands prepare the module:

```bash
mkdir claude-quickstart && cd claude-quickstart
go mod init claude-quickstart
go get github.com/anthropics/anthropic-sdk-go/v2
```

The last line is Go's install step. Its counterparts are `npm install @anthropic-ai/sdk` in a TypeScript project and `dotnet add package Anthropic` in a C# project.

The developer writes `main.go`:

```go
package main

import (
	"context"
	"fmt"
	"log"

	"github.com/anthropics/anthropic-sdk-go/v2"
)

func main() {
	client := anthropic.NewClient()

	message, err := client.Messages.New(context.Background(), anthropic.MessageNewParams{
		Model:     anthropic.ModelClaudeOpus5_6,
		MaxTokens: 1000,
		Messages: []anthropic.MessageParam{
			anthropic.NewUserMessage(anthropic.NewTextBlock("Suggest five names for a log viewer.")),
		},
	})
	if err != nil {
		log.Fatal(err)
	}

	for _, block := range message.Content {
		if textBlock, ok := block.AsAny().(anthropic.TextBlock); ok {
			fmt.Println(textBlock.Text)
		}
	}
}
```

Although the import path ends in `/v2`, the package name used throughout the file is `anthropic`. The three standard imports each have a job here: `context` supplies `context.Background()`, `log` ends the program on an error, and `fmt` prints.

The prompt is wrapped twice. `anthropic.NewTextBlock` holds the text, `anthropic.NewUserMessage` turns that block into a user message, and the result goes into a `[]anthropic.MessageParam` slice.

`client.Messages.New` hands back two values, `message` and `err`. The program tests `err != nil` and calls `log.Fatal(err)` before it touches the message. The reply arrives as a list of content blocks in `message.Content`, and the type assertion `block.AsAny().(anthropic.TextBlock)` succeeds for the text blocks, which are the ones printed.